An in-house employment lawyer has just heard from a manager that an engineer is starting time off today. He has a few details in his head and wonders whether he should type them right away or start with nothing.

Either way works with log-leave, the skill in the employment-legal plugin from Anthropic's claude-for-legal repository that adds a new leave to the leave register. The command can be run alone:

```
/employment-legal:log-leave
```

It can also be followed by a description of the leave, covering the employee or role, the leave type, the jurisdiction and the start date:

```
/employment-legal:log-leave
Sarah (Sr. Engineer, works in California) just started FMLA today for a
serious health condition. Intermittent. No designation sent yet.
```

Since he already knows where the engineer works and what kind of leave it is, he uses the second form and writes those details after the command.